Luis maintains a support bot that tries to attach three plugin folders mid-session. The call throws, his retry code runs a bare plugin refresh, and none of the three ever show up.

His retry drops the folder list. In the TypeScript Agent SDK, when `reloadPlugins()` rejects, none of the folders in its `addPlugins` option are added, so the retry must pass them in `addPlugins` again.

For three causes of rejection, the session keeps the plugins it had before the call: a relative `path` or malformed entry, the `disableSideloadFlags` managed setting turned on by an administrator, and a sandbox that couldn't be rebuilt. Each has its own error message and fix, so Luis should read the message, deal with the cause, and then resend all three folders. The `addPlugins` option requires Agent SDK v0.3.301 or later and Claude Code v2.1.301 or later.